Between clinic shifts, a physiotherapist named Anouk has about ten free minutes. She has completed every lesson of the Claude Academy course "AI Capabilities and Limitations" and wonders whether she can check her understanding in that gap, and how many tests still lie ahead of her.

The course has a single quiz, called the Course Quiz and labeled "Quiz 1 of 1". Claude Academy lists it at 8 minutes, so the listed time fits her break. The quiz comes directly after the "Next Steps" lesson, which is the last lesson of the course. To take it, Anouk opens academy.claude.com/courses/ai-capabilities-and-limitations/course-quiz. The item that follows the Course Quiz, shown as "Up next", is the completion badge.